**Q: Our Claude Enterprise settings list "Chat" and "Chat + Claude Code" seats. What are those?**

Those are legacy seat types. They can appear in Organization settings > Organization and access when a Claude Enterprise organization was provisioned before the transition to the single Enterprise seat, which all new Enterprise plans now use. If you see them, the billing description for the current Enterprise seat isn't the one written for your setup, so look for the guidance on Chat and Chat + Claude Code seats instead. One other legacy plan type exists: seat-based plans with Standard and Premium seats. Both legacy types transition to the single Enterprise seat at their next renewal.